# Questions about the Google-Managed Project Data Controls endpoint

**What does it return?**
This Claude API endpoint, `GET /v1/organizations/providers/google/projects/{project_number}/data_controls`, gives the encryption keys and storage buckets that a Google Cloud project uses for Claude on Google Cloud's Agent Platform, along with a status for each region.

**Can any organization query any project?**
No. Proof that the organization owns the project has to come first.

**Can the project ID go in the URL?**
The path expects the project's number, for example `123456789012`, and not its ID.

**Which headers matter?**
The endpoint is in beta, which makes `anthropic-beta: google-managed-data-controls-2026-09-01` mandatory. Sending `anthropic-version` is optional.

**Which region does a request to Claude fall under?**
That follows from the Google endpoint the request is sent to, and it matters because keys and buckets are configured separately for each region.

| Region code | Google endpoints |
|---|---|
| `us` | US multi-region endpoint; regional endpoints of locations named `us-…` |
| `eu` | EU multi-region endpoint; regional endpoints of locations named `europe-…` |
| `sg` | The `asia-southeast1` regional endpoint |
| `global` | The global endpoint |

**If Google serves a global-endpoint request from Europe, does it count as `eu`?**
It stays `global`. That code applies to the global endpoint wherever Google serves the request.

**Is it safe to hard-code those four region codes?**
Code should tolerate unfamiliar ones, because Anthropic may add regions.